**Q: We blocked `downloads.claude.ai`. Existing machines seem fine, but on new laptops Claude Desktop on 3P won't start a chat. What's going on?**

The new laptops haven't downloaded the VM workspace bundle and the Claude CLI binary yet. Claude Desktop on third-party (3P) gets both from `downloads.claude.ai`, and when that host is unreachable, chats, tasks, and Code sessions can't start on a device that lacks them.

Your existing machines are exposed as well. App updates often change one or both components, and the app then downloads the new versions from the same host.

Either allow the host on your perimeter firewall or use the offline installer variant. That variant includes both components in the installer package, so devices installed with it aren't affected by this problem.